Someone on Free, Pro, Max, or Ultra who wants their personal Outlook and OneDrive available in Claude for Android or Claude for iOS starts on the web, because Claude on the web is where a personal Microsoft account gets connected. The connection does not have to be repeated for each chat. After that single step, which any kind of Microsoft account goes through once, turning on the Microsoft 365 connector in a conversation is what lets Claude use the account there.